A developer at a publishing house runs a job that removes unused credentials from Claude Tag Bundles. His log currently prints only "done" after each request, so nobody can tell afterwards which credential went away.

The response already carries that information. When the Claude API's beta Delete Bundle Credential endpoint (`DELETE /v1/organizations/claude_tag/bundles/{bundle_id}/credentials/{credential_id}`) succeeds with HTTP 200, it returns a `BetaClaudeTagDeletedBundleCredential` object, which confirms that a credential was deleted:

```json
{
  "bundle_credential_id": "bundle_credential_id",
  "type": "bundle_credential_deleted"
}
```

The `type` field is `"bundle_credential_deleted"`, and `bundle_credential_id` is a string holding the identifier the credential had. His job can check `type` and write `bundle_credential_id` to the log. He should note that the response field is named `bundle_credential_id`, while the path parameter he sent is called `credential_id`.